**Are `inputRequests` and `requestState` mutually exclusive in MCP?**

*I read the rule as "one or the other," so my Model Context Protocol 2026-07-28 client throws if it sees both.*

Remove that check. The rule for `InputRequiredResult`, the result a server sends when it needs additional input before completing a request, says at least one of the two MUST be present, and both together are valid. The schema's own example combines `"resultType": "input_required"`, an `inputRequests` map holding an `elicitation/create` request and a `sampling/createMessage` request, and `"requestState": "eyJsb2NhdGlvbiI6Ik5ldyBZb3JrIn0"`. Shortened to the elicitation entry, it looks like this:

```json
{
  "resultType": "input_required",
  "inputRequests": {
    "github_login": {
      "method": "elicitation/create",
      "params": {
        "message": "Please provide your GitHub username",
        "requestedSchema": {
          "type": "object",
          "properties": { "name": { "type": "string" } },
          "required": ["name"]
        }
      }
    }
  },
  "requestState": "eyJsb2NhdGlvbiI6Ik5ldyBZb3JrIn0"
}
```